**Q: I maintain an MCP server that is slow to start. I recall that Claude Code added an environment variable for the startup timeout back in the 0.2 releases. Am I remembering that correctly?**

Yes. Claude Code 0.2.41 made the MCP server startup timeout configurable through an environment variable named `MCP_TIMEOUT`. The same release made a second change to startup: MCP server startup no longer blocked the app from starting up. For errors from an MCP server, an earlier release had already added a diagnostic option: version 0.2.31 introduced an MCP debug mode, run with the `--mcp-debug` flag.